**Q: Draft geometry estimate, not yet confirmed. Can it count as rung 3 in quote-build?**

It can, but only with the estimator's explicit say-so in the current run, and that say-so is recorded. Rung 3 of the hours ladder in the Claude for Manufacturing `quote-build` skill covers hours derived from a geometry estimate by the CAM path or the feature path. The estimate's `approval.status` must be `confirmed`, or `draft` with that recorded say-so. The cutting data matters too: `cutting_data_basis` has to be `plant_library` or `estimator_entered`. Two things are excluded from rung 3. One is anything built on `fusion_default` cutting data, and the other is anything from an unconfirmed model where the estimator has not given that say-so.